**A team hit its Claude Enterprise spend cap and asked me for more. They're clearly using it a lot, so should I just approve?**

Look first. A cap-increase request in Claude Enterprise is a prompt to investigate, not an automatic yes. Before approving, confirm that the extra spend is justified and isn't a symptom of something else. Heavy usage can come from settings, such as the most capable model at a high effort level serving as the default for routine work. The analytics dashboard shows spend by model, top consumers and where usage is climbing, which helps you tell the two cases apart. Approve once you're satisfied the work really needs the additional spend.